**A teammate saved our vault credential with a trailing slash and a capitalized hostname, while the agent's MCP server URL has neither. I thought these had to be identical strings. Do we need to redo it?**

Those differences are harmless. Claude Managed Agents matches a vault credential's `mcp_server_url` to the MCP server's URL after normalizing, not byte for byte. The scheme and host are lowercased, and default ports and trailing slashes are stripped. A credential stored for `https://MCP.Linear.app/mcp/` therefore still matches a server declared as `https://mcp.linear.app/mcp`, and spelling out the default port explicitly wouldn't break it either. Normalization has limits, though: a different path, a different subdomain or a non-default port does prevent the match.